**Questions and answers: the On-Call Kit and its INC-2043 test fixture**

*What is the On-Call Kit?*
It is a reference implementation published by Anthropic in the GitHub repository anthropics/oncall-kit, and it is neither maintained nor open to contributions. When an alert fires in a team's incident channel, Claude investigates and posts a first-pass diagnosis with a link behind every claim. A human decides what to do, and Claude then watches the fix land and writes down what was learned.

*Where do its playbooks come from?*
Teams do not write them from scratch. A guided setup drafts the playbooks from the team's own incident history, reading past incidents such as alert threads.

*Is INC-2043 one of Anthropic's real incidents?*
No. The file `test-fixtures/corpus/threads/INC-2043.md` is a test fixture, and its title says so with the words "FICTIONAL — test fixture". The person named in it, its date and the failure it describes were all invented, and none of them should be cited as fact.

*What does the made-up thread contain?*
It traces one incident from start to finish in six messages. A bot announces a firing alert, and a responder picks it up and investigates. That responder names a root cause and reports the fix. The final message closes the incident after the metrics recover:

```
**Priya Shah** [+33m]: metrics back to baseline. resolving. ✅
```

*Does Claude appear in the thread?*
It does not. The only speakers are the alerting bot and the fictional human responder, who handles the diagnosis, the fix and the resolution alone.